A meeting-notes product feeds Claude transcripts of very different lengths. To leave room for the answer, the developer estimates each transcript's size and shrinks the output limit by hand, and the estimate is often wrong.

The Claude Messages API makes that guesswork avoidable. The app can request the maximum possible tokens without knowing the exact input size, then check `stop_reason`. The value `model_context_window_exceeded` means Claude reached the model's context window limit before reaching `max_tokens`. The response is still valid, but the window limited it, so it should be treated as truncated. With the Anthropic Python SDK:

```python
client = anthropic.Anthropic()
response = client.beta.messages.create(
    model="claude-opus-5-6",
    max_tokens=20000,
    messages=[
        {"role": "user", "content": "Large input that uses most of context window..."}
    ],
)

if response.stop_reason == "model_context_window_exceeded":
    print("Response reached model's context window limit")
```

Claude 4.5 and later models can return this value; earlier models need the `model-context-window-exceeded-2025-08-26` beta header.